**The ClickHouse connector for Claude: browsing and querying**

The ClickHouse connector is a listing in the Claude marketplace that links Claude to a user's ClickHouse Cloud databases. Its one-line description is "Query and explore your ClickHouse Cloud data." Once the connector is added, the user works through natural conversation with Claude, and the connector supplies a set of named tools for the work on ClickHouse Cloud.

Exploration covers four kinds of things: organizations, services, databases and table schemas. Six of the connector's tools carry names that match them. For organizations there are `get_organizations` and `get_organization_details`. For services there are `get_services_list` and `get_service_details`. Databases and tables each have a listing tool, `list_databases` and `list_tables`.

Querying is the second half of the description. The connector runs SQL against the data held in ClickHouse Cloud, and the listing says the user gets "instant analytical answers" from those queries. The tool for this job is `run_select_query`. One condition applies to this SQL: it is read-only, so a query sent through the connector reads data and does not change it.

The two abilities fit together in a single conversation. A user who does not remember how a ClickHouse Cloud service is laid out can first ask Claude what databases and tables exist, look at a table's schema, and then ask an analytical question that is answered with a read-only query.